Sentiment and support trouble both say something about whether an account will renew, and Claude Cowork can read each from its own system during a renewal risk audit. How recent calls went, plus the most recent quarterly business review (QBR), comes in through Gong. Tickets that are still open or were recently escalated can be weighed in the score through Zendesk, which the audit does not require and which is set up as a custom connector.